**The temptation to fix the failing test case**

Three test cases keep failing for a restaurant reservation agent on the Claude API, and the developer thinks of handing them to the session that rewrites the prompt so it can patch them. An eval hillclimb, which improves an app through rounds of proposed changes, rules this out. Its cases are split, and the held-out set, also called the test split, must stay held out. The session that proposes changes must not see held-out content. The rule also limits a custom results page built beyond `report.html`: nothing it shows about a test case may feed the next change. The page can report the held-out score with its interval, while test-split transcripts, artifacts and judge explanations appear only as links.